Someone at a veterinary practice saved the triage agent's version number in a config file weeks ago. A colleague has changed the agent since then, and now every attempt to push new instructions from that file is refused, although the API key is fine and the request is well formed.

This is a standard case of a conflict in Claude Managed Agents (beta). Updating an agent with a stale `version` fails with HTTP 409 and the inner error type `conflict_error`, which is the type for any request that conflicts with the resource's current state. The number in the config file describes an agent that has moved on. In the Python or TypeScript SDK, `client.beta.agents.retrieve` reads the agent as it stands now, and `client.beta.agents.update` can then be called with the current `version`. The handler should recognise this case by status 409, never by the `message` text, which can change.